Having just inherited an agent deployment from a colleague who changed teams, Kwame has two questions: where to change how many rejected requests end a session, and where the code that does the policy work lives.

The deployment is built on the `openshell-policy` quickstart in Anthropic's claude-quickstarts repository, which governs network access for Claude Managed Agents sessions in NVIDIA OpenShell sandboxes. Settings are in `agentpolicy.yaml`: the review mode, the breaker (which stops a session after `max_rejections` rejected proposals, 3 by default), what each profile admits, and the API address that sandboxes reach.

The implementation is under `src/agentpolicy/`. It covers prepare, grow, promote, shrink and stop, along with the environment map, the audit collector, the clients for the prover and the gateway, and the Claude reviewer. Kwame edits the YAML file for the threshold and reads the package for the logic.